More than 500 and fewer than 50,000 peaks: that is the range a cell must fall within to pass filtering before PeakVI analysis of single-cell ATAC-seq data, with the upper bound meant to remove potential doublets. The cell filters are `adata.obs['n_peaks'] > 500` and `adata.obs['n_peaks'] < 50000`, where `n_peaks` counts peaks per cell. Peaks get their own threshold of accessibility in at least 10 cells, applied with a scanpy function:

```python
sc.pp.filter_genes(adata, min_cells=10)
```

These thresholds come from the quality-control step of `atac_peakvi.md`, in the scvi-tools skill of Anthropic's Bio-Research plugin.